**Q: Our Ontora workspace is hosted in the EU. Am I right that I should pick the EU connection when linking it to Claude, and that I'll only get the access I already have in Ontora?**

Correct on both counts. The Ontora connector offers an EU and a US connection, and you choose the one for the region where your workspace is hosted, so an EU-hosted workspace calls for the EU connection. To connect, you sign in with your Ontora account and select the workspaces you want to connect. Access through the connector then follows your Ontora workspace membership and permissions.